A developer who builds an inventory assistant for bike shops keeps a spreadsheet of every platform feature he depends on. One column records HIPAA eligibility as a plain yes or no. He has separate rows for the assistant's saved persona, its running conversations and its environments, and wonders whether each row needs its own answer.

All of those rows belong to Claude Managed Agents, a beta offering (header `managed-agents-2026-04-01`) in which a versioned agent configuration is referenced by ID to start sessions. Claude Managed Agents is not eligible for HIPAA, and that status extends to all Managed Agents sub-features. He can enter "not eligible" for `/v1/agents`, `/v1/sessions` and `/v1/environments` alike.

He should keep the zero data retention (ZDR) column separate. ZDR has an exception for self-hosted Managed Agents under Legacy ZDR, whereas the HIPAA status is stated for every sub-feature with no such exception.